"How much revenue did we book last quarter?" is a typical question for the BigQuery assistant at a note-taking app company. The developer wants it to cover pipeline and usage questions too, without spending tokens on all three topics for every query.

Agent Skills solve this through progressive disclosure: the Skill's files sit on a filesystem, and Claude loads only what the task requires. A suitable layout is:

```text
bigquery-skill/
  SKILL.md        (overview, points to reference files)
  reference/
    finance.md    (revenue metrics)
    sales.md      (pipeline data)
    product.md    (usage analytics)
```

For the revenue question, Claude reads `SKILL.md`, finds the reference to `reference/finance.md`, and calls bash to read just that file. `sales.md` and `product.md` remain on the filesystem and consume zero context tokens until needed. The filesystem-based model is what makes this selective loading possible.